# Decision Guide: Can Your Organization Use Linked Billing?

Linked billing is a beta Claude Console feature that connects your organization to a third-party app. Anthropic then charges you directly for Claude usage in that app, and no API key changes hands. Work through these questions in order.

**1. Does the app offer it?** Not every app supports linked billing yet. If yours doesn't, there is nothing to link.

**2. How do you pay for Claude?** Your organization has to be billed directly by Anthropic. These arrangements are excluded:

| Arrangement | Can link? |
|---|---|
| Claude through a cloud provider such as Bedrock, Vertex AI, or Foundry | No |
| Claude subscription plan (Pro, Max, Ultra, Team, Enterprise) | No |
| Console organization paying through the AWS, Google Cloud, or Azure marketplace | No |

Having no Claude account or Console organization isn't an obstacle. You can create them at no cost while linking, and you should add credits before the app sends requests.

**3. Do you have HIPAA, FERPA, or CMEK requirements?** Then linking isn't available during the beta. Linked requests execute in the app's organization, where your business associate agreement (BAA), encryption keys, and retention settings, including zero data retention, don't apply.

**4. Do you expect your Console settings to cover this traffic?** They won't. Besides encryption keys and retention, IP allowlists in your organization don't reach these requests either. The connection alters billing only, and the terms and data arrangements for your use of Claude in the app are unchanged.

**5. Who will approve?** Only someone with the Admin or Billing role can. Anyone else should pass the request to a member who holds one of those roles.